`chat_contact:read` is a Zoom classic OAuth scope described as "View current user's team chat contact information", and it covers two APIs: Get user's contact details and List user's contacts. Its write counterparts, `chat_contact:write` and `chat_contact:write:admin`, each have a single associated API, Send new contact invitation. These listings appear in the scope reference of the Zoom plugin in Anthropic's knowledge-work-plugins repository.